`Claude Code access has not been granted for this account. Contact your administrator.` is the message that the sign-in page shows under `Authorization failed` after some logins from Claude Code. It means that your Claude Enterprise organization has set your role to Custom and that none of the custom roles assigned to your groups grants Claude Code. A member on the Custom role receives access only through those custom roles, which is why no change you make in Claude Code clears the error.